Before a Managed Agents session resource can point at a local file, Java code needs an ID for that file, and an upload supplies it. The beta call `client.beta().files().upload(...)` in the Anthropic Java SDK returns an object whose `id()` fills the resource's `fileId`. The upload input is a plain `java.nio.file.Path`, handed directly to `.file(...)` on `FileUploadParams.builder()`.

```java
var file = client.beta().files().upload(
    FileUploadParams.builder().file(Path.of("data.csv")).build());
var fileResource = BetaManagedAgentsFileResourceParams.builder()
    .fileId(file.id())
    .build();
```